**Order of operations for Claude Managed Agents in Python: send the prompt, open the stream, read events. Correct?**

Swap the first two. The stream-first pattern opens the event stream, sends the `user.message` inside the `with` block while the stream is live, and only then iterates:

```python
with client.beta.sessions.events.stream(
    session_id=session.id,
) as stream:
    client.beta.sessions.events.send(
        session_id=session.id,
        events=[{"type": "user.message", "content": [{"type": "text", "text": "Review the auth module"}]}],
    )
    for event in stream:
        ...  # process events
```

The order matters because a Managed Agents stream delivers only the events that occur after it opens. If you send first, anything the session emits before the stream is open won't reach your loop. Even with this order the stream can fail or end early, so reconnect until the turn is over.